When should a podcast app's client stop listening to its show-notes agent? The developer's first rule, quit at the first pause, abandoned work that was waiting on a transcript lookup. His second rule, never quit, left the loop open after the notes were done.

The session is a Claude Managed Agents session created with async tools (`async_tools={"type": "enabled"}`), so the agent keeps working while calls run. The stopping rule, called the idle-break gate, holds just as it does without them: at a `session.status_idle` event with `requires_action`, keep reading the stream; at any other idle, stop.

The gate settles only when the loop ends. Calls are still answered as their tool-use events arrive, since an idle might never come for a call that waits on the client. A stream that merely drops or closes isn't a reason to stop either: reconnect until the turn is over.